**Raised the thinking budget on an older Claude model and the call started failing**

*Legacy service on Opus 4.6, using extended thinking. I set `budget_tokens` to 10000 so it can reason more and left `max_tokens` at 1000 because replies are short. Now I get an error. Is 10000 too high?*

The number is fine; its relation to `max_tokens` is the problem. With extended thinking on Opus 4.6 and earlier models, the Claude API requires `budget_tokens` to be less than `max_tokens`, and 10000 exceeds 1000.

```
# Wrong: budget_tokens must be < max_tokens
thinking: budget_tokens=10000, max_tokens=1000  -> Error!

# Correct
thinking: budget_tokens=10000, max_tokens=16000
```

Raise `max_tokens` above the budget. This rule concerns the older models: Claude Opus 5.5, for example, rejects the `budget_tokens` form with a 400 altogether.